Removing a Claude Tag Bundle Domain from a shell takes three variables: the Bundle's identifier (`capp_` prefix) in `BUNDLE_ID`, the Bundle Domain's identifier (`apr_` prefix) in `DOMAIN_ID`, and an API key in `ANTHROPIC_API_KEY`. With those set, run:

```bash
curl https://api.anthropic.com/v1/organizations/claude_tag/bundles/$BUNDLE_ID/domains/$DOMAIN_ID \
    -X DELETE \
    -H 'anthropic-version: 2026-10-21' \
    -H 'anthropic-beta: experimental-claude-tag-2026-10-21' \
    -H "Authorization: Bearer $ANTHROPIC_API_KEY"
```

This command invokes the Claude API's beta Delete Bundle Domain method.